**`OTEL_RESOURCE_ATTRIBUTES` format in Claude Code**

`OTEL_RESOURCE_ATTRIBUTES` is the environment variable that adds custom attributes, such as a department or cost center, to the OpenTelemetry data that Claude Code exports. Its value is a list of key=value pairs separated by commas. Only US-ASCII characters are allowed, and six kinds of character are excluded even from that range: control characters, whitespace, double quotes, commas, semicolons and backslashes.

```bash
export OTEL_RESOURCE_ATTRIBUTES="department=engineering,team.id=platform,cost_center=eng-123"
```